**Q: Wi-Fi dropped for a minute and my Python script quit answering custom tool calls in Claude Managed Agents. Bug?**

That is expected if your script is the simple streaming loop from the Python SDK's beta API, the synchronous pattern that branches on each call's `evaluated_permission`:

```python
with client.beta.sessions.events.stream(session.id) as stream:
    for event in stream:
        match event.type:
            case "agent.custom_tool_use":
                match event.evaluated_permission:
                    case "allow": ...
                    case "ask": ...
```

It has four gaps of this kind. A dropped stream is not handled, a restart of your process is not handled, an error in your tool stops the loop, and a failed event send stops it too. The reference custom tool loop, a longer `async` version built on `AsyncAnthropic`, covers all four cases. It needs Python 3.11 or later and `anthropic` 2.19.0 or later.